An HTTP proxy that restricts how long a connection may last, or how large it may grow, doesn't meet the requirements for carrying a Claude Enterprise MCP tunnel's outbound traffic to Anthropic. Both kinds of limit are ruled out on every forward proxy, whether or not it intercepts TLS. Include this rule when you ask your network team for the tunnel's required forward proxy settings.